# Claude Fable 5 and Claude Fable 5.1 compared

Anthropic released Claude Fable 5.1 (`claude-fable-5-1`) on September 1, 2026 to succeed Claude Fable 5 for long-running agentic coding, knowledge work, and research. Claude Mythos 5.1 (`claude-mythos-5-1`) launched alongside it for Project Glasswing participants.

## What the models had in common

| Topic | Terms on September 1, 2026 |
|---|---|
| Base price | Both new models cost $10 / $50 USD per million tokens, matching Claude Fable 5. |
| Data retention | All three require 30-day retention, and zero data retention is unavailable unless Anthropic expressly authorizes it. |
| Progress updates | All three write short progress updates between tool calls. |

An interface that shows users what an agent is doing can read those updates through a beta from the same day. With the `thinking-display-updates-2026-08-18` header, `thinking.display` accepted `"updates"` as a third value. The reasoning itself arrives with an empty `thinking` field, the same as under `"omitted"`, and the updates arrive as text. At most one `thinking` block precedes a tool call.

## What to know about the 5.1 models

- **Limits.** Both launched with a 1M token context window by default, 128k max output tokens, and adaptive thinking that is always on.
- **Tool selection.** The `tool_choice` parameter kept its `auto` and `none` types unchanged. The `any` and `tool` types aren't supported on either 5.1 model and produce a 400 error. Where tool inputs must match a schema, use strict tool use or structured outputs.

## Where Claude Fable 5.1 launched

It was offered on five platforms from the first day: the Claude API, Claude in Amazon Bedrock, Claude Platform on AWS, Claude Models on Google Cloud (Google managed), and Claude in Microsoft Foundry.